**Silently dropped settings in a hand-written macOS profile for Claude Desktop**

Settings can go missing without any error when a single `com.apple.ManagedClient.preferences` payload names more than one preference domain, because macOS may apply just one and discard the rest. This matters to administrators who author a profile by hand, for example to manage Claude Desktop and Claude Code together. The fix is a dedicated payload for Claude Desktop's domain, `com.anthropic.claudefordesktop`.